Correcting how a linked cloud account was classified may require a support request, so an applicant should know each account's purpose before linking it. The classification comes from a prompt that may show up while a company, applying through a software vendor's link, adds a cloud account to its application for Enterprise Frontier Safeguards, a beta Anthropic program. In that prompt, the Verification Portal (Anthropic's site for program applications) offers two answers: internal use or customer use.